Enterprise Frontier Safeguards (EFS), when offered to customers in beta, supports Claude models from four families.

- Fable: `claude-fable-5-2`, `claude-fable-5-1`, `claude-fable-5`
- Opus: `claude-opus-5-6`, `claude-opus-5-5`, `claude-opus-5`, `claude-opus-4-8`, `claude-opus-4-7`, `claude-opus-4-6`, `claude-opus-4-5-20251101`
- Sonnet: `claude-sonnet-5-6`, `claude-sonnet-5-5`, `claude-sonnet-5`, `claude-sonnet-4-6`
- Haiku: `claude-haiku-5-5`, `claude-haiku-4-5-20251001`

Eligible customers can use these models with their safety data in a bucket that you or they hold.